A ski resort's trail-report agent runs on two clusters, one on Amazon EKS and one on Google Kubernetes Engine (GKE). Both have the `cma-sandboxes` Helm chart, which gives each self-hosted Claude Managed Agents (beta) session its own pod. With no traffic at all, the EKS cluster shows two sandbox pods waiting and the GKE cluster shows none. The on-call engineer suspects either a leak on one side or a broken install on the other.

Both clusters are behaving as designed. The waiting pods are the warm pool: pods that the chart keeps ready for new sessions. The `sandbox.warmPoolSize` setting controls the count, and its default is two. GKE is the exception, because the chart doesn't keep ready pods there. Capacity planning should count the two standing pods on EKS and leave them out on GKE.